**Looking up the canonical spelling of tag keys**

*Before I write a parser for Usage and Cost Analytics API rows, is there a way to see exactly how our project tag keys are capitalized?*

Yes, provided you hold the right credential. An Enterprise Admin API key that has the `read:project_tags` scope can list your organization's project tag keys as they're stored. That stored form is what matters for a parser, because report rows display a key the way it's stored, which may differ from what your request sent. Requests treat keys as case-insensitive, so a successful query doesn't confirm your spelling. Build the lookups from the listed keys. Reporting by project tag is in beta, with the header `analytics-usage-cost-2026-08-24`.